The tau2-bench companion file of the `eval-audit-and-sweep` skill, used in Anthropic's "Picking the Right Model" workshop, tells Claude how to handle the output of a tau2-bench sweep. It explains how to read pass rate, `agent_cost`, output tokens and generation time from `results.json`. It also covers emitting three plots: `sweep_tokens.png`, `sweep_cost.png` and `sweep_latency.png`.